**Q: The class name `GoogleCloudBackend` sounds generic, so I figured I'd use it for our Google managed Claude setup. What do I need to export?**

Hold off, because that class is for the other offering. In the Anthropic Java SDK, `GoogleCloudBackend` serves Claude Models on Google Cloud (Anthropic managed), and it is in beta. The Google managed offering uses `VertexBackend` from `com.anthropic:anthropic-java-vertex`.

If you do move to the Anthropic managed offering, install `com.anthropic:anthropic-java-google-cloud` alongside `anthropic-java`. `GoogleCloudBackend.fromEnv()` then reads `ANTHROPIC_GOOGLE_CLOUD_WORKSPACE_ID`, `ANTHROPIC_GOOGLE_CLOUD_PROJECT` and Google Application Default Credentials:

```java
AnthropicClient client = AnthropicOkHttpClient.builder()
    .backend(GoogleCloudBackend.fromEnv())
    .build();
```

`GoogleCloudBackend.builder()` is available as well.